**Why a settings change may not show up in an existing Slack thread**

An admin who edits Claude Tag's custom instructions, plugins, or skills and then replies in a thread already under way won't see the change, because those three stay as they were when the thread started. Domain rules and connections are the exception, since they take effect request by request; a newly added connection is usable mid-thread when you mention the service by name. To check any change to Claude Tag's configuration, start a new top-level thread.